**An Admin API key is the most powerful key, so it can list users and fetch chats through the Compliance API, right?**

No. The directory endpoints (organizations, users, roles, and groups) and the content endpoints (chats, files, projects, project attachments, and sessions) of the Claude Compliance API require a Compliance Access Key that carries the relevant scope. An Admin API key cannot reach them.

Only three areas fall outside that rule:

- The Activity Feed accepts any key with the `read:compliance_activities` scope.
- The Safety Case endpoints accept some Compliance Access Keys and Console Admin API keys.
- Reading a flagged message takes an access token instead of a key.

For users and chats, provision a Compliance Access Key and grant it the scopes those endpoints need.